**Checking prompt cache behavior for one Claude Code session**

Hit ratio, cache misses, tokens re-cached and warm/cold state became visible for each session in Claude Code 2.1.251 (August 28, 2026). A person reading the figures directly found them on a new prompt-cache line in the output of the `/cost` command. A script that builds a custom status line had a counterpart to that line, an object called `prompt_cache`.